**Q: When cubic reviews code with Claude, is the model just reading the changed lines it was handed?**

No, it can move around the codebase. cubic's automated code review relies on Claude's ability to use tools, one of the two capabilities for which cubic chose Claude Sonnet 4. Co-founder Paul Sanglé-Ferrière described the setup in Anthropic's case study on cubic: "We give Claude essentially an IDE, just like a human would be reviewing code on their laptop." An IDE is an integrated development environment, the application in which developers read and edit code. He added: "It has a bunch of tools that allow it to navigate through the codebase and find problems."